The JSON Schema given to Claude Agent SDK structured outputs can be an ordinary object written by hand, with no schema library involved. This TypeScript example describes company information:

```typescript
const schema = {
  type: "object",
  properties: {
    company_name: { type: "string" },
    founded_year: { type: "number" },
    headquarters: { type: "string" }
  },
  required: ["company_name"]
};
```

It declares three properties, two strings and one number, and lists only `company_name` as required. The object is passed to `query()` as the `schema` value inside the `outputFormat` option.